An organization that keeps client-matter numbers in its own system may want claude.ai projects labeled to match, so that Claude Enterprise usage and cost add up per matter. Only eligible Claude Enterprise organizations can do this from code, and the Claude Help Center explains eligibility in the article "Track spend by cost code with project tags". The feature that does the job is the Admin API for project tags, a beta identified by the header `ce-project-tags-2026-10-09`.